A quantitative analyst on a small trading desk spends her week switching between tasks: pricing an equity option on Monday, valuing an interest rate swap on Tuesday, checking a currency trade on Wednesday. She wants a single add-on for Claude that spans all of these instead of one narrow tool per product.

Pyvar Derivatives fits that brief. It is a plugin listed in the Claude marketplace on claude.com, and it offers 62 functions. Its listing names the Black-Scholes (BS), Heston, SABR, Dupire and LSM models, and it covers exotic options, bonds, IRS/CDS (interest rate swaps and credit default swaps) and FX (foreign exchange). Her option, her swap and her currency trade all fall inside that range. To get it, she opens `https://claude.com/marketplace/plugins/pyvar-derivatives` and chooses "Add to Claude", which opens in a new tab.